At a community theater, staff have begun asking Claude whether a task is allowed under the house AI rules, and each person first gets a question back about where the policy is kept. The AI use policy lookup skill in the Claude for Nonprofits plugin works this way: the first time someone asks, Claude needs the location, and the person points to the document through a connector or drops it into the chat.

The general manager, who holds the Owner role, can spare everyone that step. Under Organization settings > Organization and access > Organization instructions, an Owner adds one line naming the document and its place, for example:

"Our AI use policy is the document called AI use policy in the shared Policies folder"

The plugin itself still needs Skills and Cowork turned on for the organization.